A mobile developer gave his team's plugin a friendly suggestion label in the company marketplace and expected Claude Code to start recommending it. It never does, even though the marketplace is allowlisted. His `marketplace.json` entry contains `"relevance": { "topic": "Android" }` and nothing more.

The entry lacks a `signals` object with at least one matcher, and Claude Code suggests a plugin only if at least one signal is set. The object accepts five fields:

- `cwd`: glob patterns for the working directory
- `cli`: names of shell commands Claude has run
- `hosts`: hostnames in URLs in Bash commands
- `filesRead`: glob patterns for files Claude has read
- `manifestDeps`: dependencies in package manifests Claude has read

One of them is enough:

```json
"relevance": {
  "topic": "Android",
  "signals": { "filesRead": ["**/*.kt"] }
}
```

The `topic` only supplies wording for the spinner tip.